An Enterprise admin who does not want Claude remembering projects and preferences from conversations can turn that capability off for the whole organization at any time. Individual users have a choice too, since nobody is required to use it and granular controls let each person manage what is remembered. These options apply to memory, the Claude app feature that Anthropic launched on September 11, 2025.